**`admin.admin_groups` in the Claude apps gateway**

`admin.admin_groups` lists the groups whose members can call the Claude apps gateway admin API with a gateway bearer token. The token is accepted when its `groups` claim includes one of the listed groups. Access granted this way is full access. The audit log records the caller as `oidc:<sub>`, where `sub` is the stable OpenID Connect user ID from the identity provider, which makes this the preferred method for human admins.